**`dispatch_analysts`: a custom tool in the Research Desk workshop**

`dispatch_analysts` is the custom tool of the head-of-research agent in Anthropic's Research Desk workshop. Participants define it in TODO(workshop-4), which teaches that a Claude Managed Agents custom tool is a name plus a JSON schema while the developer's own server does the work. The server side comes in TODO(workshop-7), where the tool call event is answered with a result event:

```
agent.custom_tool_use  ->  user.custom_tool_result
```

The answer is needed because, in the `requires_action` state, the platform waits on that server.